**Q: We already launch self-hosted sessions through a wrapper script. Can it load an extra MCP config file, and will those servers survive mid-session?**

Yes to loading. A wrapper is the script a Claude Code self-hosted runner (public beta, Team and Enterprise plans) starts in place of the Claude Code binary. Add `--mcp-config` after `"$@"`:

```bash
exec "$CLAUDE_RUNNER_CLAUDE_BIN" "$@" --mcp-config /etc/claude/mcp.json
```

Survival depends on two conditions. The session's delivered MCP servers can be updated while it runs, and your file's servers keep running through that only if the wrapper passes the full environment to the child, which `exec` does. Version matters as well: before Claude Code v2.1.299, the stdio, HTTP, and SSE servers from that file shut down at the first such update that didn't name them.